**All the requests in my batch share the same long prefix, yet some of them missed the prompt cache. Is that a bug?**

Not necessarily. Prompt cache hits inside a concurrent Claude API batch are best-effort, so a shared prefix does not guarantee that every request reads from cache.

The 50% batch discount applies to every token in the request either way, including cache reads and cache writes. Caching is still worth leaving on, because the two discounts stack when a hit occurs. When forecasting the cost of a batch job, use the hit rate you observe on your own runs and avoid assuming that all requests will hit.